**The noun contract as a mod's only declaration**

A noun contract, the `types/index.d.ts` file of a Claude Code mod, is the only place where that mod declares the noun it adds. Here a mod means a Claude Code plugin whose behaviour lives in a hooks module, and a noun means a member of the `$` object passed to hooks, such as `$.telemetry`. The rule covers the mod's own declaration. An engine that has the same noun too makes a declaration of its own, and it does so in `claude-code.d.ts`.